Fast mode in Claude Code is a high-speed configuration for supported Opus and Fable models. With it on, the model responds up to 2.5x faster, and each token costs more than it does at standard speed. It is meant for interactive work where waiting slows you down, such as rapid iteration on code or live debugging. The `/fast` command toggles it, and it should be switched off whenever cost matters more than latency.